A winery has asked a tasting-notes writer to include it in the setup where retained prompts and responses stay in the vendor's Google Cloud bucket. The developer's idea is to register the winery and see whether anything complains.

Enterprise Frontier Safeguards (EFS), in beta on Claude Models on Google Cloud (Google managed), puts a check ahead of registration, and the platform performs it. The vendor downloads Anthropic's eligibility list and matches the winery against it. It also keeps the list's ID, recognizable by its `elst_` prefix, because the call that creates the winery's user profile and marks it as eligible needs that ID.

If the winery turns up on the list, profile creation follows. If it doesn't, the vendor takes the question to its Anthropic account team.